A head of infrastructure decides what each kind of agent may reach, while a separate team runs the machines the sandboxes live on. She needs a way to put her name on those limits. In the openshell-policy quickstart of anthropics/claude-quickstarts, each limit is a ceiling, a file stating the most network access an agent's sessions may ever hold, and nothing in the quickstart accepts a ceiling that is unsigned or changed since signing.

As the policy owner, she makes the signing key on her own machine and not on the sandbox host:

```sh
agentpolicy ceiling keygen --key <file> --identity <you@corp>
```

Here `<file>` is the key file and `<you@corp>` is her identity. The command prints an entry, which she adds to `policy/signers.yaml`.